# Dialogue: scripting self-hosted Claude Managed Agents where each command gets a fresh shell

*Two developers discuss a tool that runs every command in a new, non-interactive shell against a Docker Compose stack of self-hosted Claude Managed Agents.*

**Mateo:** I exported the variables for the `ant` CLI once, yet my requests went to the hosted service.

**Lin:** Your shell dropped them. `ant` reaches your own server only when `ANTHROPIC_BASE_URL` and `ANTHROPIC_API_KEY` are set for it, and otherwise it calls the hosted service. Repeat them on every `ant` command, from the directory that holds `.env`:

```bash
ANTHROPIC_BASE_URL=http://127.0.0.1:8400 \
ANTHROPIC_API_KEY=$(grep '^CMA_SERVER__API_KEY=' .env | cut -d= -f2) \
ant beta:agents list --format raw
```

**Mateo:** Why not my Claude API key there?

**Lin:** That one is for the server's model calls. Clients send the server API key, `CMA_SERVER__API_KEY`.

**Mateo:** Next I wanted to chat with the agent through `ant beta:sessions connect`.

**Lin:** It requires an interactive terminal, which your tool lacks. Split the exchange in two: `ant beta:sessions:events send` posts the message, and `ant beta:sessions:events list` shows the reply.

**Mateo:** I'd also like to open the session in the console on my server.

**Lin:** From the step where you try the console, each `docker compose` command needs `COMPOSE_FILE` set to both Compose files. Your shell won't remember it, so prefix it every time. Also strip the Anthropic variables, so the shell's values never reach the server:

```bash
COMPOSE_FILE=docker-compose.yml:docker-compose.oidc.yml \
env -u ANTHROPIC_BASE_URL -u ANTHROPIC_API_KEY -u ANTHROPIC_AUTH_TOKEN \
docker compose logs -f cma-server
```